**asana, jira and linear plugins**

The asana, jira and linear plugins are the project-tracking plugins in anthropics/claude-tag-plugins, the repository that connects @claude (Claude Tag) to SaaS services. The asana plugin covers tasks, projects, sections and comments, with list, search and create/update operations. The jira plugin covers search with JQL, creating and transitioning issues, comments and sprints. The linear plugin covers issues, projects, cycles and teams.